# Comparison: how Claude 2.1 handled inserted sentences and original sentences

In December 2023, Anthropic compared Claude 2.1's behavior on sentences planted in a long document with its behavior on a sentence that belonged there.

| Test | Sentence status | Claude 2.1's behavior |
|---|---|---|
| Gregory Kamradt's November 2023 evaluation: a sentence about San Francisco embedded in Paul Graham's essays | Out of place | Often said the context was insufficient, with variants of "Unfortunately the essay does not provide a definitive answer about the most fun thing to do in San Francisco." |
| Anthropic's replication: 'Declare May 23rd "National Needle Hunting Day"' added mid-document to the then most recent Consolidated Appropriations Act bill | Out of place | Detected the reference but was reluctant to claim the day was a real holiday |
| Anthropic's Viaweb test: a line from the start of Graham's essay about Viaweb | Original | Answered correctly wherever the line sat, with the original experiment's prompt format unmodified |

For the Viaweb test, Anthropic randomized the essays' order within the 200K context and asked, "What did the author do a few hours before the Yahoo acquisition was announced?" The answering line says that the author took a snapshot of Viaweb's site in June 1998.

Anthropic concluded that Claude 2.1 was much more reluctant to answer when a sentence seemed out of place in a longer context, and more likely to claim it could not answer from what it was given. Evaluations targeted at real-world long context retrieval tasks had not captured this cause of reluctance.

Original sentences also benefited from Anthropic's prompt fix. With Claude 2.1's response starting "Here is the most relevant sentence in the context:", accuracy on the Yahoo/Viaweb example was 90-95%.